**Reverse setup: big model writes, small model critiques?**

*Cost idea for the Claude API advisor tool: run `claude-opus-5-5` as the main model and let `claude-sonnet-5-5` chime in as a cheap advisor. Allowed?*

No, that request fails with `400 invalid_request_error`. The advisor tool (beta) requires the advisor, which is the `model` inside the tool definition, to be at least as capable as the executor, which is the request's top-level `model`. `claude-sonnet-5-5` is not a valid advisor for a `claude-opus-5-5` executor.

The tool saves cost in the other direction: the faster, lower-cost model does most of the generation and consults a stronger one for planning. This pairing is valid:

```json
{
  "model": "claude-sonnet-5",
  "tools": [
    {"type": "advisor_20260301", "name": "advisor", "model": "claude-opus-5-5"}
  ]
}
```